**Security posture endpoint: current state only**

The Compliance API's Security posture endpoint returns an organization's current results and retains no history of them. Its counterpart, the Activity Feed, records attestation activities but sometimes delivers one late. Because of these two limits, a change can be visible in one source and absent from the other. Comparing them once a day shows what a security information and event management (SIEM) store is missing. An integration that only reports current results can leave this comparison out.